An architecture firm's agents spent Thursday generating material schedules and saved them in their working folders. On Friday the database is rolled back to Wednesday's backup. The developer wants Thursday's output and assumes it can be collected whenever convenient.

There is a deadline on self-hosted Claude Managed Agents. Two groups of sessions lose their `/workspace` files after sandboxes start:

* Sessions that are newer than the backup, such as those the firm created on Thursday.
* Sessions that were just archived during the restore cleanup, when each session that ended after the backup gets archived.

The developer copies the `/workspace` files of both groups while sandboxes are still stopped. In the restore sequence, the copy comes after pausing agents again and redoing the archives and deletes, and before workers and sandboxes are started.